**Q: A subagent called my video-encoding custom tool, which takes ages. I'd like to tell the agent each time a chunk finishes. Which progress event do I send?**

A custom tool has no way to send progress while it runs. In Claude Managed Agents with async tools (beta, header `managed-agents-2026-04-01`), a call has only one result, so you can't use results to deliver interim updates.

The way to pass along an update is to send a message to the session, for example a `user.message` saying that three of eight chunks are encoded. Note who receives it: the primary thread reads the message, even though a subagent made the call. Save the call's single result for the final outcome of the encoding job.